**`role` values for Console and API organizations on Create Invite**

The `role` parameter of the Claude API's Create Invite endpoint (`POST /v1/organizations/invites`) sets the role of the invited user, and its accepted values vary by organization type. Console and API organizations accept four: `user`, `developer`, `billing` and `claude_code_user`. The `admin` role cannot be assigned through the API. This body invites a developer to such an organization:

```json
{
  "email": "user@example.com",
  "role": "developer"
}
```